**Choosing a Zoom MCP tool from the user's need**

Which Zoom MCP server tool to call depends on what the user is after, and the Zoom plugin's zoom-mcp skill pairs four needs with preferred paths:

| Need | Preferred path |
|---|---|
| Search by topic or what was discussed | `search_meetings` → `get_meeting_assets` |
| Inspect all meeting-linked assets | `get_meeting_assets` |
| List recordings by user/date | `recordings_list` |
| Fetch recording-oriented resources for a specific meeting | `get_recording_resource` |

Only the topic search chains two tools together.